**Targeted diagnostics, comprehensive diagnostics and standalone reports in the Zoom Probe SDK**

The probe-sdk skill of the Zoom plugin (a partner-built Claude plugin in the anthropics/knowledge-work-plugins GitHub repository) separates two diagnostic steps in the Probe SDK lifecycle and mentions one optional reporting class.

| | Targeted diagnostics | Comprehensive diagnostics |
|---|---|---|
| Lifecycle step | Third | Fourth |
| Calls | `diagnoseAudio(inputConstraints, outputConstraints, duration)` and `diagnoseVideo(constraints, { rendererType, target })` | `startToDiagnose(jsUrl, wasmUrl, config, statsListener)` |
| Character | One call for audio, one for video | The app streams live stats and waits for the final report payload |

Both steps take place within the same architecture. The SDK runs in the user's browser and relies on three parts: media APIs for permissions and devices, a renderer path (video tag, WebGL, WebGL2 or WebGPU), and a network probing runtime made of JS/WASM and a domain endpoint.

The SDK has two classes, `Prober` and `Reporter`. Initialization is `const prober = new Prober()`. Adding `const reporter = new Reporter()` is optional, and the skill reserves it for standalone feature or basic reports.

A typical final report holds three things: the network diagnostic result, basic info entries and supported feature entries. The skill warns that field names may vary by version. Basic info can appear as `basicInfo` or `basicInfoEntries`, and features as `supportedFeatures` or `featureEntries`. For that reason it recommends version-aware adapters.